**If I forget to convert the `httpx.AsyncClient` I pass as `http_client=`, will the `anthropic` Python SDK 1.x fail quietly on some later request in production?**

No, this mistake is loud and early. On 1.x, giving `http_client=` a client from the old `httpx` package, whether `httpx.Client` or `httpx.AsyncClient`, raises `TypeError` when the Anthropic client is constructed. You will hit it before a request goes out.

The SDK's HTTP layer is now `httpx2`, the maintained and API-compatible fork of `httpx`, and the client has to be built from that package. The synchronous case shows the pattern:

```python
import httpx2
from anthropic import Anthropic

client = Anthropic(http_client=httpx2.Client())
```

For the async case, build the client with `httpx2.AsyncClient` in place of `httpx.AsyncClient`.